The `url_not_allowed` code from the Claude API's web fetch tool has two families of causes. One is domain filtering, which includes the rules in your organization's settings. The other is a set of restrictions on Anthropic's side, with examples being private addresses, `robots.txt`, and URLs that look like they hold a credential you did not supply. In both families the fetch is blocked, and the code arrives inside a `web_fetch_tool_result_error` in a 200 response.